Seeing `anthropic.` at the start of a model string during code review is a sign of Amazon Bedrock conventions, since Bedrock uses prefixed model IDs. If the code under review builds a client for Claude Platform on AWS instead, such as Python's `AnthropicAWS` or TypeScript's `AnthropicAws`, the prefix has to go. That Anthropic-operated service identifies models the way the first-party Claude API does, so the correct value is the bare ID, for example `claude-opus-5-6`, with nothing in front of it.